**We sampled production faithfully, found almost no thinking in it, and got no drops. So our history handling is compatible with preserved thinking, right?**

That conclusion goes further than the data. On Claude API models with preserved thinking, such as Claude Fable 5.1 or Opus 5.5+, an edit to earlier turns invalidates the `thinking` blocks after it. If your traffic really carries little thinking, few blocks ever meet the check, so the absence of breaks shows low exposure. It isn't a pass: your harness might still rewrite history and simply have little reasoning to lose. Report it as a finding about exposure. To test the harness itself, make a dedicated capture whose assistant turns hold thinking, using tasks that need reasoning or a raised `output_config.effort`.